**`platform_telemetry_destination_updated`**

`platform_telemetry_destination_updated` records that the configuration of a telemetry destination was updated. It appears in Anthropic's Compliance API feed (`GET /v1/compliance/activities`). State changes are included, and so are changes of the destination's workspace scope, meaning either the scope type or the workspace list changed through an update's `workspace_ids`. The workspaces that an update took off the list or put on it are also recorded as workspace_removed and workspace_added activities.